**Change memo: switching models in a non-promptable Claude course finder**

**Context.** Our course finder calls the Claude API with structured outputs, which have Claude answer in a schema that we define. Claude returns course IDs, and our code displays the matching catalog entries. That lookup is the product-enforced limit behind our non-promptable classification on Claude Platform. Next sprint we move to a different Claude model, and our deployment uses a customer-managed key.

**Risk: the key.** Some features are turned off or changed under a customer-managed key, and that includes structured outputs with some models. Before the switch, we need to check what the key turns off or changes and whether that touches structured outputs on the model we're adopting.

**Required: retest.** We tried to break the limit before launch. A model change is one of three events that call for another attempt, along with a prompt change and a feature change. We also plan to reword the system prompt for the new model, so two triggers apply. QA will try to get output beyond course IDs, and the results go into the test record beside the launch results.

**After rollout: monitor.** The on-call engineer watches for replies that go past the limit. Accounts that repeatedly attempt to get around it are throttled or blocked.

**Owners.**

| Task | Owner |
|---|---|
| Check what the customer-managed key affects | Platform team |
| Try to break the limit and record results | QA |
| Watch replies, throttle or block repeat attempts | On-call engineer |